**Always-on thinking with Managed Agents on Google Cloud**

To run Managed Agents with adaptive thinking on Google Cloud, look at who manages the offering. Adaptive thinking, Claude's per-request decision about reasoning, is always on in Managed Agents. The Google managed offering lists the feature solely for the Messages API and has no Managed Agents entry for it. The offering that lists both APIs is Claude Models on Google Cloud (Anthropic managed).